**`/law-student:irac-practice`**

`/law-student:irac-practice` is the essay-grading skill in the Law Student Plugin of Anthropic's claude-for-legal repository. It grades a student's essay written in IRAC form (issue, rule, application, conclusion) on four things: structure, issues, rules and analysis. The skill also tracks patterns across sessions. One limit is firm in the plugin's README: it "Never rewrites."

```
/law-student:irac-practice
```